The Oak National Academy plugin is listed in the Claude marketplace on claude.com. Its listing describes what it offers as "Free, national curriculum-aligned Oak teaching resources" and carries an "Add to Claude" link for adding the plugin to Claude. The components included with it cover checking curriculum sequences, finding pupil misconceptions, meeting an accessibility standard and applying Oak's curriculum principles.